`Mcp-Param-Region` is an example of a custom header in MCP's SEP-2243 (Streamable HTTP transport, created 2026-02-04), produced by a tool parameter annotated `"x-mcp-header": "Region"`. If the header is omitted while the request body contains the value, as below, the server MUST reject the request with HTTP 400 and the `HeaderMismatch` error code.

```json
"region": "us-west1"
```

The SEP numbered that code `-32001`; the current specification uses `-32020`. An intermediary MAY reject the request with a 400 status code.